**Q: My understanding is that auto mode in Claude Code will approve a fetch of credentials from the cloud metadata service on its own. Is that still right?**

No, that changed in Claude Code 2.1.257, released September 1, 2026. The release added a rule called Containment Escape to auto mode, one of Claude Code's permission modes. Under the rule, three kinds of action stopped being auto-approved:

- fetching cloud metadata credentials
- egress evasion
- cross-tenant reach

One exception applies: these actions can still be auto-approved when your environment marks them as expected. So if a workflow that fetched metadata credentials went through automatically before that version and no longer does, the Containment Escape rule is the first thing to consider.